**Troubleshooting: cleaning up message batches**

These entries cover deletion and retention in the Message Batches API, the Claude Platform feature that processes groups of Messages requests asynchronously.

**Symptom: a batch submitted by mistake is still running, and you want it gone.**
Deletion applies to batches after processing. For one that is in progress, the order is cancel first and delete second. Cancel the batch, allow for the fact that cancellation might not take immediate effect, and then send `DELETE /v1/messages/batches/{batch_id}`. A submitted batch cannot be modified, so if the goal was to fix the requests, submit a corrected batch as a new one.

**Symptom: a batch finished days ago and you assume you must wait for its data to age out.**
No waiting is needed. Once a batch has been processed, `DELETE /v1/messages/batches/{batch_id}` can be called whenever you choose.

**Symptom: results disappeared earlier than your calendar said they would.**
Check which timestamp you counted from. Request and response data is stored for up to 29 days after the batch is created, so the relevant field is `created_at`. Counting from `ended_at` gives a deadline that is too late by however long processing took. After the 29 days, results can no longer be downloaded.

**Symptom: you expected prompt deletion to make batching count as zero data retention (ZDR).**
The `/v1/messages/batches` endpoint is not eligible for ZDR. Asynchronous processing depends on storing data on the server, with retention of up to 29 days. Deleting a batch early is a cleanup option and does not alter that status.